Priya is starting a Go command-line tool that drafts release notes with Claude. She has an empty module and needs to know which dependency to add and what to put in her import block.

She needs the Anthropic Go SDK, which requires Go 1.25+. One command adds it, and the path ends in `/v2`:

```bash
go get github.com/anthropics/anthropic-sdk-go/v2
```

The import path does not spell out the package name, so it is worth remembering: code refers to the package as `anthropic`. Settings for the client, such as the API key, live in a separate `option` subpackage.

```go
import (
	"github.com/anthropics/anthropic-sdk-go/v2" // imported as anthropic
	"github.com/anthropics/anthropic-sdk-go/v2/option"
)
```

With both imports in place, she can write `anthropic.NewClient(...)` and pass it values like `option.WithAPIKey(...)`.